Tax on marketplace-billed Claude usage is the marketplace's job. Anthropic meters a pre-tax quantity of Claude Consumption Units (CCUs, the invoicing unit on these platforms), and the marketplace deals with tax. When Azure Marketplace is the one handling it, the platform is Claude in Microsoft Foundry; when AWS Marketplace does so, the platform is Claude Platform on AWS.